**I subscribed to status updates for three MCP tasks. Can I assume the server will notify me about all three?**

Check the acknowledgement before assuming that. With the MCP Tasks Extension (SEP-2663, created 2026-04-27), a server answers `subscriptions/listen` with a `notifications/subscriptions/acknowledged` notification. Its `params.notifications.taskIds` holds the task IDs for which the server has agreed to send status notifications, if there are any. The TypeScript shape is:

```typescript
export interface SubscriptionsAcknowledgedNotification extends Notification {
  method: "notifications/subscriptions/acknowledged";
  params: {
    notifications: {
      taskIds?: string[];
      // Other existing fields...
    };
  };
}
```

Compare that list with the IDs you requested. The field is optional, so it may be missing. For any task that isn't listed, you can follow its status by polling `tasks/get`.